A retired schoolteacher wants a small program that turns her handwritten-then-typed family letters into a tidy timeline using the Claude API. She subscribes to no Claude plan and represents no company. What is her way in?

Of the three ways to get started with the Claude API, two don't apply to her. Claiming included monthly API credits requires a Claude Max, Ultra, or Team plan. Contacting sales about a trial is for those evaluating the Claude API for enterprise use. The remaining route is to buy credits, which she does on the Billing page in the Claude Console at `platform.claude.com/spending/billing`. The smallest purchase allowed is $5 USD, and a standard account accepts major credit cards. A purchase is necessary because the Claude API offers no free tier and no self-serve trial, and new accounts include no free credits.